Halfway through a setup ticket, an engineer at a pet-food subscription company notices that she has mixed instructions for two different AWS offerings while wiring up a delivery-planning agent. Her company's account uses Amazon Bedrock.

Claude Managed Agents is in beta on both offerings, but the operator differs. Through Amazon Bedrock, AWS operates the service. The agent's built-in tools run in your own AWS account or on your own machine, and AWS's documentation is what you follow to set that up.

Through Claude Platform on AWS, Anthropic operates the service. There you choose between a cloud environment, where Anthropic runs the sandbox (the isolated workspace for commands and files), and a self-hosted sandbox, whose worker program runs on your infrastructure and uses the platform's credentials instead of an environment key.

For her Bedrock account, AWS's documentation is the one to keep open.